**Our backend needs a refresh token for Claude users. Connector sign-up is the first time we meet them, so isn't that the natural moment to get it?**

Wait for a sign-in from your product, and request the refresh token there. The sign-in request that your authorization server sends to `auth.claude.com` during connector sign-up should have no `offline_access` in its `scope`. The risk falls on tokens you already hold: a new connector sign-in that includes `offline_access` can end your product's refresh token for that person. So a customer who signed in with Claude on your product and later adds the connector could lose that token. Signing in with Claude is in beta, and its behavior can change.